Writing up a document or deck and editing a financial model are separate kinds of finance work, and Alice Fong at Anthropic assigns a different product to each. For writing and synthesizing information in documents and decks, the corporate finance team member turns to Claude Cowork. To make edits with Claude in the financial model itself, she opens Claude for Excel. She uses the pair in parallel.